A response containing an `access_token` and a `refresh_token`, along with other fields, is what a successful PKCE (Proof Key for Code Exchange) token exchange with Zoom should return. To try one, the PKCE guide in the partner-built Zoom plugin, part of Anthropic's knowledge-work-plugins repository on GitHub, sends the form fields `grant_type=authorization_code`, `code`, `redirect_uri` and `code_verifier` as form-urlencoded data, authenticated with base64-encoded `CLIENT_ID:CLIENT_SECRET` in a Basic header. The curl POST goes to `https://zoom.us/oauth/token`.

```bash
curl -X POST https://zoom.us/oauth/token \
  -H "Authorization: Basic $(echo -n 'CLIENT_ID:CLIENT_SECRET' | base64)" \
  -H "Content-Type: application/x-www-form-urlencoded" \
  -d "grant_type=authorization_code" \
  -d "code=YOUR_AUTH_CODE" \
  -d "redirect_uri=YOUR_REDIRECT_URI" \
  -d "code_verifier=YOUR_CODE_VERIFIER"

# Should return { access_token, refresh_token, ... }
```